# Test plan: failure paths in a hand-written Claude calendar agent

**Scope.** A Python agent that calls `client.messages.create` with `model="claude-opus-5-6"` and executes Claude's `tool_use` blocks through a dispatcher function, `run_tool`.

**Code under test.**

```python
def run_tool(name, tool_input):
    if name == "create_calendar_event":
        if "attendees" in tool_input and len(tool_input["attendees"]) > 10:
            raise ValueError("Too many attendees (max 10)")
        return {"event_id": "evt_123", "status": "created",
                "title": tool_input["title"]}
    raise ValueError(f"Unknown tool: {name}")

tool_results = []
for block in response.content:
    if block.type == "tool_use":
        entry = {"type": "tool_result", "tool_use_id": block.id}
        try:
            entry["content"] = json.dumps(run_tool(block.name, block.input))
        except Exception as exc:
            entry["content"] = str(exc)
            entry["is_error"] = True
        tool_results.append(entry)
```

**Cases.**

1. *Ten attendees.* The entry has `type`, `tool_use_id` and JSON `content`, with no `is_error` key.
2. *Eleven attendees.* The same three keys are present, `content` reads `Too many attendees (max 10)`, and `is_error` is `True`. That flag is the one structural difference from case 1.
3. *A name the dispatcher lacks.* `run_tool` raises rather than handing back an error dict, so the `except` branch flags the entry and `content` begins with `Unknown tool:`.
4. *Two blocks, the first failing.* Expect two entries. The exception is caught per block, so the second call runs normally.
5. *A text block among the tool calls.* It adds no entry, because only blocks of type `"tool_use"` are dispatched.

**If the agent later moves to the tool runner.** The tool runner, in the SDK's `beta` namespace, runs the loop itself. A `@beta_tool` version of `create_calendar_event` keeps the same `raise ValueError("Too many attendees (max 10)")`. The catching and flagging shown above are then no longer application code, because the runner wraps errors internally.